**Unsupported roles in the Go SDK's `mcp` package after the v2 upgrade**

Input with a role that is neither `user` nor `assistant` passed through `mcp.ToMessage` in v1 of Anthropic's Go SDK, with the role copied into the resulting message. Version 2, which uses Claude API version `2026-10-21`, rejects such input. Callers whose data may contain other roles should handle the error that the function now returns for them, whose type is `*mcp.UnsupportedValueError`.